**Q: We're on Claude Enterprise and I want usage and cost data by API. Who has to set up access, and can one key see all our child organizations?**

Setup goes through your primary owner. That person turns on the Analytics API in claude.ai and afterward creates a key there with the `read:analytics` scope. This key is what a Claude Enterprise organization sends to the Usage and Cost Analytics API, which is in beta.

For the second part, the level at which the key is created matters. Reporting across the child organizations of a parent organization calls for a `read:analytics` key that was created at the parent organization level.